Several times a day, a technical writer at an insurance company is stopped mid-draft and asked to sign in to Claude Desktop again with a code. His company routes the app through its own gateway, and the prompt returns whenever his access token expires.

A release on 2026-08-20 changed this for third-party (3P) deployments. Claude Desktop v1.34493.0 made gateway device-code sign-in refresh silently, instead of prompting for a new sign-in each time the access token expires. There is a condition: the gateway must also issue a refresh token, the credential used to obtain a new access token. He should confirm that his app is on v1.34493.0 or later. If the prompts continue, the question for the gateway's administrator is whether it issues a refresh token along with the access token.